**Q: Set `limit=10` on Claude's org activity summaries call, still got every day in the range. Why?**

`limit` does not yet shorten the results on this endpoint. For `GET /v1/organizations/analytics/summaries` (Get Activity Summaries in the Claude API), `limit` is an optional query parameter for results per page. It accepts 1 to 1000 and defaults to 100. The day series, which has at most 366 entries, is currently returned in full in one page regardless of the value.

To get only ten days, narrow the range with `starting_date` (inclusive) and `ending_date` (exclusive), since the endpoint returns one entry per day. Access requires a Claude Enterprise plan and an API key with the `read:analytics` scope.